**Q: I'm porting my Managed Agents Update Session script from Claude Platform on AWS to Google Cloud. I figured I'd swap the hostname and keep the `anthropic-workspace-id` header. Is that enough?**

No, the Google Cloud (Anthropic managed) call has a different shape. Anthropic's example sends no `anthropic-workspace-id` header, unlike the AWS example. The workspace ID is part of the URL path, together with the project and the location `global`. After those segments comes `/invoke`, and then the API path `/v1/sessions/$SESSION_ID`:

```
https://claude.googleapis.com/v1/projects/$ANTHROPIC_GOOGLE_CLOUD_PROJECT/locations/global/workspaces/$ANTHROPIC_GOOGLE_CLOUD_WORKSPACE_ID/invoke/v1/sessions/$SESSION_ID
```

Authentication changes as well: a Google access token in an `Authorization: Bearer` header takes the place of AWS SigV4 signing. The beta header `anthropic-beta: managed-agents-2026-04-01` and the JSON body carry over unchanged.